Henrik, an analyst, wants to see when his agent created or revised each forecast report. He currently compares files by hand.

A `PostToolUse` hook in the Claude Agent SDK runs a script after a matching tool call completes. The `matcher` names the tool and `command` names the script. The Claude Cookbook chief of staff example uses two entries in `.claude/settings.local.json`, so that both Write and Edit operations on financial reports are logged for audit and compliance:

```json
"hooks": {
  "PostToolUse": [
    {
      "matcher": "Write",
      "hooks": [{"type": "command", "command": "$CLAUDE_PROJECT_DIR/.claude/hooks/report-tracker.py"}]
    },
    {
      "matcher": "Edit",
      "hooks": [{"type": "command", "command": "$CLAUDE_PROJECT_DIR/.claude/hooks/report-tracker.py"}]
    }
  ]
}
```

In that example, the Python script records activity in `audit/report_history.json`. Henrik supplies his own script in `.claude/hooks/` and passes `setting_sources=["project", "local"]` to `ClaudeAgentOptions`, since `"local"` loads this settings file.